# Troubleshooting: a `.mcp.json` server's tools are missing on the first turn

**Applies to:** Claude Agent SDK applications that load Model Context Protocol (MCP) servers from a `.mcp.json` file.

**Check 1: is the file loading?** It belongs at the project root and needs a top-level `mcpServers` object:

```json
{
  "mcpServers": {
    "filesystem": {
      "command": "npx",
      "args": ["-y", "@modelcontextprotocol/server-filesystem", "/Users/me/projects"]
    }
  }
}
```

Default `query()` options enable the `project` setting source, which picks the file up. An explicit `settingSources` value replaces that default, so it has to include `"project"`.

**Check 2: is the server still connecting?** Servers start connecting at session start, and the first turn waits only for some. A status of `pending` in the init message means that the server was still connecting. It continues in the background, and Claude can use its tools after it connects.

**Check 3: which wait applied?** These rules cover a server from a settings file or plugin that has no cached tool list and doesn't provide the `permissionPromptToolName` tool:

- When `options.mcpServers` contains a stdio, HTTP, or SSE server, the first turn waits up to `MCP_TIMEOUT` (30 seconds by default).
- Failing that, it waits up to 2 seconds if tool search is turned off, the model lacks tool search, or `ANTHROPIC_BASE_URL` is set to a gateway while `ENABLE_TOOL_SEARCH` is unset.
- In the remaining case, only a named server or one with `alwaysLoad: true` gets up to 2 seconds. Other servers get no wait.

**Fix for the last case:** name the server by listing one of its tools in `allowedTools`, for example `mcp__filesystem__*`, or set `alwaysLoad: true` on its config. Before v2.1.284, naming a server had no effect on the first-turn wait.